**Editor's corrections to a draft wiki article on Claude in Amazon Bedrock**

The draft describes Claude in Amazon Bedrock, which offers the Messages API on the `bedrock-mantle` endpoint. Five sentences need fixing before publication.

> "Anthropic engineers run the inference servers."

AWS manages the infrastructure, and Anthropic personnel have no access to it. The term is zero operator access. Add that a sensitive application can stay entirely inside the AWS security boundary and still use the Messages API shape known from the Claude API.

> "With an IAM assumed role, you sign requests with your company login."

The login is only the first step. The developer authenticates through the corporate identity provider, next assumes the role, and then signs with temporary credentials from AWS STS. The session runs 12 hours at most.

> "Bearer tokens can be created only in the console."

The Amazon Bedrock console does generate both kinds of bearer token (Amazon Bedrock API key), short-term and long-term. A short-term token can also come from one of AWS's token generator libraries.

> "A short-term token is good for 12 hours in any region."

Twelve hours is the ceiling. The token ends sooner if the AWS session that generated it ends sooner, and it is valid only in the region where it was generated. Mention that its permissions match those of the generating IAM identity.

> "Long-term tokens expire by themselves eventually."

That holds only when an expiration date is set; without one the token never expires. It carries the permissions of the IAM user that owns it, and AWS recommends this type for exploration alone.